**Things (AppleScript)** is a Claude Desktop Extension for the Things personal task manager, and its tool list includes these seven retrieval tools:

- `get_inbox`
- `get_today`
- `get_upcoming`
- `get_anytime`
- `get_someday`
- `get_logbook`
- `get_trash`

Each name begins with the prefix `get_`. They are part of the 21 tools that the extension's Claude marketplace listing shows, and the extension reaches Things through AppleScript automation.